A chief of staff at a nonprofit has to forward a supplier evaluation to the executive director and wants to know in advance how the document will be organized.

The `/vendor-review` skill in Anthropic's Operations plugin (anthropics/knowledge-work-plugins on GitHub) defines a Markdown output template. It opens with the vendor name, the date and the review type, followed by a short summary:

```markdown
## Vendor Review: [Vendor Name]
**Date:** [Date] | **Type:** [New / Renewal / Comparison]

### Summary
[2-3 sentence recommendation]
```

Six more sections come after the summary, in this order: Cost Analysis, Risk Assessment, Strengths, Concerns, Recommendation and Negotiation Points. Because the summary is a recommendation of two to three sentences placed at the top, the director can read the conclusion first and continue to the cost and risk sections for the supporting analysis.